**`5xx` responses from `POST /v1/organizations/plugins/{plugin_id}`**

Any `5xx` from the served-version endpoint of the Claude Enterprise Plugins API leaves the outcome uncertain, because the version members are served might have changed. The request is safe to repeat, so retry with backoff up to a limit of your own. Before stopping, get the plugin with `GET /v1/organizations/plugins/{plugin_id}` and read `served_version_id`. A `503` is usually a temporary failure, such as a scan result that is unavailable. If the `503` persists, choose another version or contact support.